# Worked example: reading a group visibility change from the compliance feed

An administrator wants to know what a recent edit did to an RBAC (role-based access control) group's visibility policy. The Compliance API activity feed can be filtered to that activity type:

```
GET /v1/compliance/activities?activity_types[]=group_visibility_updated
```

One item in the response's `data` array, shortened and with a placeholder ID, looks like this:

```json
{
  "type": "group_visibility_updated",
  "group_id": "<tagged group ID>",
  "policies": [
    {"visibility_type": "discover", "audience": "everyone"},
    {"visibility_type": "view_members", "audience": "members"},
    {"visibility_type": "share_with", "audience": "none"}
  ]
}
```

**Step 1: identify the group.** The `group_id` field is the tagged ID of the group whose policy was updated.

**Step 2: read each entry as a pair.** `visibility_type` names the visibility facet that the entry grants, and `audience` names who is granted it. Here `discover` goes to `everyone`, `view_members` goes to `members`, and `share_with` has the audience `none`. Facets can be `"discover"`, `"share_with"`, `"view_members"` or `"unspecified"`. Audiences can be `"everyone"`, `"members"`, `"none"` or `"unspecified"`, so `"unspecified"` has to be handled in both fields.

**Step 3: compare with the earlier state.** The `policies` array shows the result of the update. The policy before the update arrives in `previous_policies`, which this shortened item omits. Each of the two arrays is optional.

**Step 4: widen the search if needed.** A separate type, `group_updated`, records that a group was updated by an RBAC admin or through SCIM provisioning. It also carries the tagged ID in `group_id`, so the administrator can match both kinds of record to the same group.